**Q: I'm new to this. With the Zoom plugin's token setup for the Video SDK, can my app ask for a particular role, or for a token that lasts a different amount of time?**

It can ask for both, within a limit. The Video SDK Token Contract Test Spec, part of the partner-built Zoom plugin in Anthropic's knowledge-work-plugins repository, lists two optional inputs to the backend token contract.

The first, `roleType`, shapes the role or permissions carried in the token's claims. The second, `expirationSeconds`, overrides the token's TTL (time to live, meaning how long the token stays valid). That override applies only within the policy window, so it is not a way to request an arbitrary lifetime. Either field can be left out, unlike the required `sessionName` and `userName`.